**Finding newly created Claude Code agents**

*We want a list of every Claude Code agent created in our organization. Which compliance event is that, and what identifies the agent?*

Look for `ccr_agent_created` in the Claude API's compliance activity feed, `GET /v1/compliance/activities`. It records that a Claude Code agent was created, and three fields identify the agent. The `agent_id` field is its `cagt_…` identifier, for example "cagt_01HX...". The `display_name` field is the agent's display name as it was at creation time, so it should not be read as the current name. The `slug` field is the agent's URL-safe identifier, which is unique within the organization. Passing `ccr_agent_created` in the `activity_types[]` query parameter limits the results to these events.